**A colleague told me the memo from Anthropic's commercial-legal review includes real redline wording and says who has to approve. True?**

That is right. The output of `/commercial-legal:review`, a skill in the Commercial Counsel plugin from the claude-for-legal repository, is a full review memo in the format of the review skill that was chosen. The routing decision, meaning which skill was applied, is logged at the top. The memo goes deviation by deviation, gives specific redline language and names an approver. It is saved wherever the House style section of `~/.claude/plugins/config/claude-for-legal/commercial-legal/CLAUDE.md` says work product goes. The plugin treats the memo as a draft for attorney review, so a lawyer still verifies and decides.